**Q: Where do I click to restrict the Claude for M365 Bedrock role to chosen users?**

A: Require assignment in the Microsoft Entra admin center:

1. Under Enterprise applications, search for the application ID in the role's trust policy. Anthropic's is `c2995f31-11e7-4882-b7a7-ef9def0a0266`, and it is listed only after consent.
2. Under Permissions, confirm admin consent for everything users need, including Microsoft Graph consent for Outlook. Once assignment is required, users can no longer consent for themselves.
3. Under Users and groups, add everyone who uses the add-in. Assigning a group requires Microsoft Entra ID P1 or P2, and members of nested groups are not included.
4. Under Properties, set "Assignment required?" to Yes and save.

The setting covers every sign-in through the application, not only Amazon Bedrock, so finish assigning users before step 4.